A Beta label, the department Engineering, and the account type API are how the claude.com changelog classifies its June 9, 2026 announcement of a Swift package that adds Claude as a server-side `LanguageModel` for Apple's platforms. The entry carrying those labels is titled "Call Claude from Apple's Foundation Models framework".